# How-to: set up workspaces, geography and tracing on Claude Platform

This sequence suits someone who administers an organization that runs Claude Managed Agents. Each step points to a Claude Cookbook recipe.

**Step 1: Manage the organization from Python.** The Admin API is reachable in the Anthropic Python SDK under a beta namespace:

```python
client.beta.organization
```

"Manage your organization with the Admin API" (August 2026) uses it for five tasks: sending user invitations, creating workspaces, auditing API keys, provisioning service accounts and reading rate limits.

**Step 2: Decide where inference runs.** "Data residency: pin an agent's inference geography" (July 2026) involves three identifiers at three scopes.

| Identifier | Scope | Role |
|---|---|---|
| `allowed_inference_geos` | Workspace | Policy on inference geography |
| `model.inference_geo` | Agent | Pins the agent to US-region inference |
| `agent_with_overrides` | One session | Overrides the geography for that session |

After pinning an agent, confirm the pin on a session, as the recipe does.

**Step 3: Trace the traffic.** OpenTelemetry spans are timed records of operations that together make up a trace. According to "Trace Claude API requests and Managed Agents sessions with OpenTelemetry" (October 2026), the Python SDK emits them for Messages API requests, streams, tool-runner loops and Managed Agents sessions. The recipe reads them attribute by attribute and then exports them to an OTLP backend.

**Step 4: Bring in the server side.** The Claude API has server-side spans too. Adding a Console destination makes those join the same trace as the spans from the SDK.